Tired of interruptions, a developer of a brewery's stock-ordering agent hard-codes a yes for each permission request so that weekend runs finish. That shortcut is ruled out: in Claude Managed Agents, `"allow"` must never be the answer to every paused tool call.

The decision is application code. In the Ruby SDK's beta client, the `result` of a `user.tool_confirmation` comes from a function the developer writes, which asks a person or applies the developer's own rule. Unattended runs get `"deny"`.

```ruby
def approve(event)
  return false unless $stdin.tty? # unattended: deny
  print "Allow #{event.name}? (y/n) "
  $stdin.gets.to_s.strip == "y"
end

client.beta.sessions.events.send_(
  session.id,
  events: [{
    type: "user.tool_confirmation",
    tool_use_id: event.id,
    result: approve(event) ? "allow" : "deny"
  }]
)
```

This code runs for tool-use events whose `evaluated_permission` is `:ask`, the marker of a paused call.